A university librarian helps run an agent that gathers reading lists, and she wants to know exactly whose results it may take links from. The IT colleague who manages it with the Anthropic Terraform provider (public beta) reads the agent through the `anthropic_beta_agents` data source, a listing of Claude Managed Agents. The attribute to check is read-only:

```
items.tools.agent_toolset_20260401.configs.web_fetch.url_sources.server_tool_results.only.tools
```

This list names the tools whose results contribute URLs that may be fetched, within `server_tool_results`, the setting for the `web_search` and `web_fetch` tools' results. It holds at least 1 and at most 128 entries, each with a different name. The librarian asks whether a blank list would mean that no results count. It would not, because an empty list is rejected; allowing no tool's results is expressed with "none" instead.